One workspace setting can stop Claude Code data sharing across an entire Anthropic organization. The sharing in question belongs to the Development Partner Program, and it ends organization-wide once an Anthropic team no longer reviews safety monitoring findings for a workspace. That review is called Anthropic Human Review. A company that offers Enterprise Frontier Safeguards (EFS) to its customers on Claude Platform turns it off by enabling EFS on a workspace, and this holds for newly created and existing workspaces alike.